**Q: Okay, so I type out a description of the app I want. What actually happens next in the CrowdStrike Falcon Foundry plugin for Claude? I'd like to know the steps before I try it.**

The plugin's listing describes five steps. First, Claude breaks your request into capabilities, the separate pieces of the app such as an API integration, a workflow or a UI extension. It then scaffolds each capability with the Foundry CLI. Implementation is delegated to whichever of the CrowdStrike Falcon Foundry plugin's skills is appropriate for that piece. After that, Claude validates the app's manifest, and finally it deploys the app to the Falcon console.